**Our plugin marketplace file sits behind an authenticated host, and the tokens expire quickly. How does Claude Code log in to fetch it?**

Use one of two fields on the `url` marketplace source, the source type that links directly to a `marketplace.json` file. The `headers` field is a map of HTTP headers that Claude Code sends with the fetch, and it suits values that stay valid long enough to write down. For values too short-lived to list there, set `headersHelper`, which is a command that prints the headers. Since your tokens expire quickly, `headersHelper` is the one that fits. Check your version before relying on it, because `headersHelper` requires Claude Code v2.1.238 or later.